**Unavailable or Gone? Comparing Two Kinds of Missing Compliance API Content**

An integration that fails to retrieve content from the Compliance API may be facing an encryption key that cannot be used or a deletion. The two cases look different and have different consequences.

**Unavailable: the encryption key cannot be used.** Customer-managed encryption keys do not reduce local session coverage, and organizations that use them receive transcripts of sessions on users' machines as usual. The behavior changes only while the key cannot be used. During that time the messages endpoint answers with 503 Service Unavailable in place of transcript content, and the session's metadata continues to be listed. A listed local session paired with a 503 therefore gives such an organization a reason to check the state of its key.

**Gone: the content was deleted.** The Compliance API offers no way back for:

- content deleted through the Compliance API itself,
- chat content that a user deleted in claude.ai,
- content that the organization's retention policy removed,
- remote sessions (sessions in the cloud) that were deleted.

Whatever must be kept has to be exported before the deletion happens.

**Gone indirectly: a scheduled task was removed.** Deleting a Cowork scheduled task or a Claude Code cloud scheduled task also deletes the sessions that its runs started. This case is hard to see from the API side. The Activity Feed, the Compliance API's log of who did what and when, has no entry for a user creating, editing, or deleting such a task, and no endpoint lists an organization's tasks.